Before moving a podcast show-notes generator from `claude-sonnet-4-6` to `claude-opus-5-5`, its developer wants to compare response times and token counts before and after the switch. She worries that any monitoring she sets up today will stop working once the model changes.

OpenTelemetry tracing on Claude Platform is available on every model, so the choice of model doesn't limit it. Both `claude-sonnet-4-6` and `claude-opus-5-5` are supported, as is every other Claude model. OpenTelemetry is a vendor-neutral standard that records a request as a trace made of spans, each span being one step such as a model request. She can set up SDK tracing, API tracing, or both, and then view the traces in the observability platform her team already has. Swapping models later leaves the feature available.